**Do all the arrows in the tres-tx-story diagram animate at the same speed? I figured one animation setting covered them.**

They share a keyframe but not the settings. The tres-tx-story skill in the TRES Finance plugin animates dashed arrows with `flowDash`, which moves `stroke-dashoffset` to -40. Outflow and inflow arrows use a dash pattern of 8 5 over 1.1s, while the gas arrow uses 4 4 over a slower 1.7s. Cards and sections fade in with `fadeUp`, using staggered delays.

```css
@keyframes flowDash { to { stroke-dashoffset: -40; } }
@keyframes fadeUp   { from { opacity:0; transform:translateY(14px); } to { opacity:1; transform:translateY(0); } }

Outflow arrows: stroke-dasharray:8 5; animation: flowDash 1.1s linear infinite;
Inflow arrows:  stroke-dasharray:8 5; animation: flowDash 1.1s linear infinite;
Gas arrow:      stroke-dasharray:4 4; animation: flowDash 1.7s linear infinite;
Cards/sections: opacity:0; animation: fadeUp .5s ease forwards; (staggered delays)
```